**Q: My understanding is that Claude Tag's network events never include request or response bodies when we self-host Agent Proxy. Is that correct?**

Only for part of the traffic. Network events are the entries in the **Network events** export on the **Activity** page. For a request that your self-hosted Agent Proxy forwards, the event holds no response status and no body.

GitHub traffic that the proxy relays to Anthropic is the exception. Those events also hold the response status, up to the first 4 KB of the request body, and up to the first 4 KB of the response body. Anthropic removes common secret patterns from those bodies, and removes the credential values it added from the response body, but it does both only on a best-effort basis.